**Q: We have time to instrument only a couple of security metrics for our agents right now. Which come first?**

Anthropic's Zero Trust for AI Agents guide says to instrument dwell time and coverage before anything else. Dwell time is the interval from the occurrence of an anomaly to human awareness of it. Coverage is the fraction of alerts that get investigated. The guide gives two reasons for putting this pair first: they are the two metrics that AI automation has the greatest leverage to move, and they matter most when exploit windows shorten. The advice is part of Phase 8 of the guide's agent implementation workflow, "Measure what matters".